**Checking an assumption: on Anthropic's Terraform data source for Claude Tag Slack workspaces, `created_at` stays put as long as the `id` is the same?**

That is right. In the `anthropic_beta_claude_tag_slack_workspace` data source, `created_at` is a read-only string giving the time the workspace was set up, by whichever route that happened. It does not change for as long as `id`, the workspace identifier starting with `slws_`, does not change. The timestamp that moves is a different attribute, `updated_at`, which gives the time Claude Tag's record of the workspace last changed.